**Staging a fixed toolset across a conversation**

A coding agent knows its six tools from the outset but wants Claude to get the deploy tool only after tests pass. Editing `tools` at that point could invalidate thinking on a model with preserved thinking. Instead, all six go in the first request, and the deploy tool carries `defer_loading: true`. When the time comes, a system message names it in a `tool_addition` block, and a `tool_removal` block can withdraw a tool the same way. This beta capability of the Claude API works with `mid-conversation-tool-changes-2026-07-01` or with `inline-tools-2026-09-15`.